The Guardian is the payroll-team feature described in the isolved People Cloud listing in the Claude marketplace. According to that listing, it analyzes every payroll run in real time, flags potential errors before the run closes, and prepares fixes for administrator approval. The listing adds a limit on its actions: "Nothing commits without sign-off." As with the rest of the connector, capabilities vary with the organization's isolved configuration and enabled services.